`push-approved-to-crm` is a skill in the XO Medtech plugin for Claude. It approves a contact's outreach email in XO Medtech and sends three things to the organization's connected CRM: the contact, their company and the email. The skill does this with the user's confirmation at each step.